`/claude-api` is a Claude Code command that can add client-side fallback to a project. Client-side fallback is beta middleware in the Claude SDKs that retries a refused request on the next model in a developer's list. The prompt names the feature and gives Claude Code the address of the page describing it:

```text
/claude-api add client-side fallback to this project, as https://platform.claude.com/docs/en/build-with-claude/refusals-and-fallback/client-side-fallback describes
```